**Q: How does the risk-assessment skill in Anthropic's Operations plugin decide how serious a risk is?**

It uses a 3×3 grid called the risk assessment matrix. One axis is likelihood, rated High, Medium or Low. The other is impact, rated Low, Medium or High. The cell where a risk's two ratings meet gives its risk level, which is one of four values: Critical, High, Medium or Low. Of the nine cells, just one is Critical, and it is the combination of high likelihood with high impact. A risk with high impact but only medium likelihood is therefore rated High rather than Critical. The skill is defined in `operations/skills/risk-assessment/SKILL.md` in the anthropics/knowledge-work-plugins repository.